**Why some actions in auto mode run instantly and others get reviewed**

Priya runs a long refactor in Claude Code and can't predict which steps go straight through. She is in auto mode, the permission mode where a classifier model reviews actions instead of her. Each action passes through a fixed decision order, and the first matching step wins:

1. Her allow, ask, or deny rules resolve the action immediately.
2. Read-only actions and file edits in her working directory are auto-approved.
3. Most other actions go to the classifier.
4. If the classifier blocks, Claude receives the reason.

A command covered by her narrow `Bash(npm test)` allow rule therefore settles at step 1. Steps 1 to 3 each have exceptions. Writes to protected paths, for example, route to the classifier even when an allow rule matches.